**`amount` and `list_amount`**

`amount` and `list_amount` are the money fields on each row of the legacy Claude Enterprise endpoint `GET /v1/organizations/analytics/user_cost_report` (Get Per-User Cost). Both are decimal strings in fractional cents, not JSON numbers and not dollars. `amount` is post-discount and pre-credit, while `list_amount` is the pre-discount list price. The `currency` field is currently always `"USD"`. The row below shows $412.80 after discount against a $516.00 list price.

```json
{
  "amount": "41280.000000",
  "currency": "USD",
  "list_amount": "51600.000000"
}
```